A regional airline's tool wrote a stand-in record weeks ago for an event it never received. The record still carries its original values, although the live results have moved on.

In the Compliance API's daily Security posture check, that record is a row 10 placeholder, used when the Security posture endpoint shows an attestation that the stored Activity Feed activities lack. It is not a frozen snapshot. Build it from the response entry, mark it as having no activity, and update its `status` and `state` on each run that shows the attestation.

When the tool looks up the control's row in the decision table, it reads the placeholder as an `attested` activity at that `attested_at`, with the value that pairs with its `status`, if any. For example, `attested_completed` pairs with `completed`, and `attested_accepted_risk` pairs with `accepted_risk`.